After building a handy automation for his coding assistant, a hobbyist game developer wants to send it to the collection where Anthropic staff share their own setups. Before spending an evening on a submission, he checks whether it would be considered.

The collection is the GitHub repository anthropics/claude-code-playground, which holds Claude Code setups, skills and demos and is maintained by the Anthropic DevRel team. Its README says, "We're not accepting outside contributions yet." It adds that issues and pull requests from outside Anthropic may be closed without review.

The warning covers both routes he might take. A pull request with his automation could be closed unread, and so could an issue that proposes the idea or reports a bug. The README points to `CONTRIBUTING.md` on this subject.